A reviewer looks at a score table for a Claude-based SQL assistant and asks why one case dropped in round three. The developer spends ten minutes searching directories for the matching run and the edit behind it.

That search goes away when the page follows the evidence rule for hillclimbs, the loop in Claude Platform's eval workflow that changes an app and rescores it each round. On a custom results page, one built beyond the standard `report.html`, every number leads to its evidence by link. Each cell links to its trace file where one exists. Each round shows the first line of its `change.md` along with its diff. The reviewer clicks the round-three cell to reach the trace for that case, then reads the round's summary line and diff to see what was edited.